**Do I always have to test `next.called` in a Claude Code mod's `.catch` handler?**

Not at `tool.check` or `plugin.register`. At those two events, a refusal still holds when it's returned after `next` resolved, so the error handler returns it without the test. With `checkGuard` and `registerGuard` as your hook functions:

```javascript
on('tool.check', checkGuard).catch(async () => {
  return { decision: 'deny', reason: 'The check failed' }
})

on('plugin.register', registerGuard).catch(async () => {
  return { refuse: 'The check failed' }
})
```

Mind the reach of the second one. On Claude Code v2.1.326 or later, that `plugin.register` refusal keeps the other mod's whole plugin out, not only the mod.